# Design note: what `sshHostAllowlist` does not contain

**Context.** We control Claude Desktop's SSH sessions, which run Claude Code on a remote machine, through Claude Code's managed settings. Our users sign in with Claude accounts, and we deploy the `sshHostAllowlist` key to limit those sessions to approved hosts. This note records the limits of that key.

**Scope.** The list decides which hosts Desktop connects to. It is not a network egress control.

**Known routes to other hosts.** Users can still reach a host outside the list, for example in these ways:

- The Claude Code CLI and the IDE extensions don't read the key.
- Inside a session, `ssh` commands that Claude runs through the Bash tool are not restricted by it.
- Allowing a name also allows whatever the `ProxyCommand` setting connects to in that name's `Host` entry in a user's SSH config.

**Jump hosts.** A jump host is an intermediate host on the way to the target. No entry can be reserved for that role, so a listed jump host is also a place where users can start a session.

**Decisions.**

1. Where we need a hard boundary, we pair the allowlist with our network or zero-trust controls.
2. We list a jump host only if we would also let users run sessions on it.
3. We deploy managed settings in two places for two purposes. Those on users' computers limit where sessions run, and those on the remote machine enforce hooks.